**Q: The PostVisit AI talk at Code with Claude argues that doctors who code with AI make engineers less necessary, right?**

No, it argues the opposite. The Code with Claude session on PostVisit AI, about a practicing cardiologist who built a working patient follow-up platform in 7 days, says it covers "why engineers matter more, not less." That position is the session's own argument. Its main thread is the full loop from clinical frustration to shipped software, following the cardiologist's work from the problem met in practice to the delivered tools. The session also takes up EHR integration, meaning connection to electronic health record systems, and HIPAA, the US health privacy law.